Suppose a user in a Claude Enterprise organization sets up a scheduled task, later edits it, and finally deletes it. A reviewer who wants to know when each step happened needs to be aware of a limit: none of the three actions is recorded in the Activity Feed of the Compliance API.